**Q: I used to look for "Managed settings failed to load" in Claude Code's `-p` output to spot bad managed hooks. The wording seems different now. How do I read the new one?**

Before v2.1.300, a `-p` run listed unloadable hooks in your organization's managed settings under `Managed settings failed to load; policies from the failed source are NOT in effect:`. From v2.1.300, the stderr block looks like this:

```text
Managed settings contain invalid entries, including PreToolUse/PermissionRequest hooks that are NOT loaded; fix or remove each entry:
  <source> (<field>): <message>
```

Every line gives the source, then the field when there is one, then the problem. Examples of problems are an unknown hook `type` and a hook declared outside the `hooks` key.